When a Claude app reasons, invokes a tool and reads the reply during an eval, the `/claude-api build-eval` transcript format records each step distinctly. The invocation gets its own turn, `{role: "tool_call", name, content}`, whose `content` is the arguments in pretty-printed form. What the tool returns becomes `{role: "tool_result", content}`. Extended thinking has no role of its own: it is attached through the optional `thinking` field to the assistant or `tool_call` turn that came right after it. These turns are stored in the case's trace file, `traces/<id>_rep<k>.json`.